**Safety checklist for the Claude SDK browser toolset?**

*Moving past a throwaway browser. What do I set up first?*

For the beta browser toolset in Anthropic's Python and TypeScript SDKs, take six steps before running your driver (the code that operates the browser) on anything but a throwaway browser:

1. Write a URL policy, a function that refuses every `navigate` URL the task doesn't need.
2. Intercept requests in the driver and check each one with the same rules.
3. Put egress policy on the container, so the network blocks what the driver can't see.
4. Confine uploads and downloads, or leave uploads off.
5. Gate consequential toolset members with the `confirm` callable.
6. Isolate the browser host in a dedicated container or VM for each session.